Prepaid expense amortization, according to the `journal-entry-prep` skill in Anthropic's finance plugin, spreads prepaid expenses over their benefit period. The typical entry debits an expense account (insurance, software, rent and so on) and credits prepaid expense. The skill lists five common prepaid categories: insurance premiums, typically on 12-month policies; software licenses and subscriptions; prepaid rent, if applicable under lease terms; prepaid maintenance contracts; and conference and event deposits.